**The `structured-outputs-2025-11-13` beta header**

`structured-outputs-2025-11-13` is the beta header that lets a Claude API request keep using `output_format`, the deprecated field that held the schema in the structured outputs beta. If a request sends `output_format` without this header, the API returns a 400 error. The header isn't needed for the replacement field: move the schema to `output_config.format`, which requires no beta header.

```text
structured-outputs-2025-11-13
```